`enabledMcpjsonServers` is a Claude Code setting that approves chosen MCP (Model Context Protocol) servers from project `.mcp.json` files, so Claude Code connects them without asking. It takes an array of strings, the server names as `.mcp.json` writes them, and it is unset by default. An entry in `disabledMcpjsonServers`, the list of rejected project servers, still rejects a server named here. This example approves `memory` and `github`:

```json
{
  "enabledMcpjsonServers": ["memory", "github"]
}
```